**Where to run the Claude Science Reviewer in a chat**

The Reviewer, the Claude Science feature that has Claude check its work, is run from the chat's activity panel when the user is working in a Claude chat. The user runs it once Claude has run code with Claude Science, the scientific research tools in Claude. Cowork tasks use a different control: in a new task in the Claude desktop app, version 19.56994.0 or later, the user selects **Review** in the task's side panel after Claude has used Claude Science.